The carousel template of the `build-mcp-app` skill (mcp-server-dev plugin, anthropics/claude-plugins-official) is a horizontal scroll rail of cards inside an MCP app widget, and its reference lists patterns that it says tested well. One is to leave out navigation chevrons, on the grounds that users know how to scroll. The same item advises omitting the CSS property `scroll-snap-type`, which can leave the initial render a few pixels off flush, and setting the scroll position after rendering instead:

```js
scrollLeft = 0
```